Setup for a sports-league statistics service has to register an environment for its Claude assistant and record the identifier for later. The Go developer wants to know what to pass and what comes back.

In Claude Managed Agents, the Anthropic Go SDK call is `client.Beta.Environments.New`. It takes a context and an `anthropic.BetaEnvironmentNewParams` with a `Name` and a `Config`, and it returns `environment, err`. The program checks `err` first and only then reads `environment.ID`, a value of the form `env_...`.

```go
ctx := context.Background()
environment, err := client.Beta.Environments.New(ctx, anthropic.BetaEnvironmentNewParams{
    Name: "league-stats-env",
    Config: anthropic.BetaEnvironmentNewParamsConfigUnion{
        OfCloud: &anthropic.BetaCloudConfigParams{
            Networking: anthropic.BetaCloudConfigParamsNetworkingUnion{
                OfLimited: &anthropic.BetaLimitedNetworkParams{
                    AllowPackageManagers: anthropic.Bool(true),
                    AllowMCPServers:      anthropic.Bool(true),
                },
            },
        },
    },
})
if err != nil {
    panic(err)
}
fmt.Println(environment.ID) // env_...
```

In production this call belongs in setup. Unless provisioning must be programmatic, version-controlled files synced with `ant apply` are the recommended route.